Consider a custom tool that appends a row to a spreadsheet for a Claude Managed Agents session (beta). The C# client adds the row, the request that carries the result fails, and the client reconnects. Reading the session's past events, it finds the call with no result, exactly as if the tool hadn't run. Executing it now would add a second row. Each tool call may run at most once, and the event history from `client.Beta.Sessions.Events.List` isn't sufficient evidence that a call is still unstarted.